**The `claude_code.api_error` event**

`claude_code.api_error` is an OpenTelemetry event that Claude Code emits once it has stopped trying to complete an API request. Failed requests are first retried internally, and only when Claude Code gives up does it send a single event. That makes the event the terminal signal for the request it describes. Its `attempt` attribute holds the number of attempts that were made.